Fetching a Claude Tag Bundle from a shell takes the Bundle's identifier, which starts with `capp_`, and an API key. With those stored in `BUNDLE_ID` and `ANTHROPIC_API_KEY`, this curl request passes the key after `Bearer` in the `Authorization` header:

```bash
curl https://api.anthropic.com/v1/organizations/claude_tag/bundles/$BUNDLE_ID \
    -H 'anthropic-version: 2026-10-21' \
    -H 'anthropic-beta: experimental-claude-tag-2026-10-21' \
    -H "Authorization: Bearer $ANTHROPIC_API_KEY"
```

The request reaches Get Bundle, the beta Claude API endpoint that retrieves one named set of Slack access for Claude.